An engineer building a recipe-import tool has an agent and an environment defined for Managed Agents. Before writing application code, he wants to start one run from his shell. So far he has been copying the new run's identifier out of the response by hand.

In Managed Agents, a run of this kind is a session, typically created per task. The `ant` CLI, Anthropic's command line tool for the Claude API, creates one and captures its ID in a single line:

```sh
SID=$(ant beta:sessions create --agent "$AGENT_ID" --environment-id "$ENV_ID" --title "Task" --transform id -r)
```

`--agent` and `--environment-id` take the IDs of the existing resources, and `--title` names the session. `--transform` extracts fields with a GJSON path, so `--transform id -r` leaves the bare ID in `SID` without `jq`. The `beta:` prefix sets the `anthropic-beta` header. Later commands accept the value as `--session-id "$SID"`.